An empty lessons section is the correct result when a user closing a legal matter chooses to skip it. Claude is instructed not to fill the gap with invented content and not to summarize lessons that the user never stated. The lessons section is the short retrospective recorded when a matter closes. This limit is set by `matter-close`, a skill in the litigation-legal plugin of claude-for-legal, the Anthropic repository on GitHub, in its list of things the skill does not do.